A list of DOIs separated by commas or newlines can be resolved, formatted or exported as one batch, and a lone identifier works as input too. Checking follows a different rule: retraction, open-access and verification checks each apply to a single citation. This split describes Scholar Sidekick, the Claude marketplace citation plugin, where batch input belongs to `resolveIdentifier`, `formatCitation` and `exportCitation`, while `checkRetraction`, `checkOpenAccess` and `verifyCitation` are single-citation tools.